**Decision guide: five questions before your code first calls Claude at a small company**

**1. Will you use Claude on a cloud platform?** If so, your cloud account decides who can use Claude, through access controls such as identity and access management (IAM). Plan access there. The remaining questions concern a Claude Console organization.

**2. Are you building with the Claude API?** Then the organization you administer is a Claude Console organization, managed in the Claude Console at platform.claude.com/settings/organization. The other kind, Claude Enterprise, is for using apps such as claude.ai.

**3. Do you need a parent organization?** A Claude Console organization works without one. Parents normally come with Claude Enterprise, and they hold linked organizations of both kinds. The nesting then reads:

- parent organization
  - Claude Enterprise organization
  - Claude Console organization
    - default workspace
    - other workspaces

A company with no parent simply begins at the Claude Console line.

**4. Is the default workspace enough?** Every organization has it. Add workspaces when teams or environments should be kept apart, for instance one per team or one per environment. Each one you add can have its own members, spend limits, and rate limits.

**5. Is your data question about place or about time?** For place, look at data residency, which sets where inference runs and where data is stored. For time, look at data retention, meaning how long Anthropic keeps data. Zero data retention is part of the retention topic. An answer about one does not answer the other, so write the two questions down separately.